# One endpoint, two conflicts: project deletion in the Compliance API

`DELETE /v1/compliance/apps/projects/{project_id}` can be refused with 409 Conflict, the status for a request that is well-formed and authorized but clashes with the resource's present state. The body's `error.type` is `invalid_request_error`, which 400 responses share, so only the status code marks a conflict. The cause depends on the kind of project.

| | Classic project (`is_coordinated` is `false`) | Project in the new projects experience |
| --- | --- | --- |
| Message says | "it has chats attached to it" | "it has sessions attached to it that this API cannot delete" |
| Trigger | Chats are still attached | A session the endpoint cannot delete, a chat connected to the owner's computer, or more than 5,000 sessions |

The classic conflict can be cleared through the API. List the chats with `GET /v1/compliance/apps/chats?user_ids[]={user_id}&project_ids[]={project_id}`, remove each with `DELETE /v1/compliance/apps/chats/{claude_chat_id}`, and repeat the project delete. The `project_ids[]` filter needs at least one `user_ids[]` value, and List organization users supplies those IDs.

The second conflict often needs a person. Sessions that the endpoint cannot delete include a thread connected to the owner's computer and a thread session that another user owns or started. The refused request removes nothing, although sessions deleted by an earlier request for that project remain deleted. Retries give the same answer until the cause is gone. For a connected thread, the owner can disconnect the computer from it in Claude, resolve it, or delete it, after which the delete can be sent again. In most cases the owner can delete the project in Claude instead, which can also leave some sessions behind. If both routes fail, contact your Anthropic representative with the `request-id` response header.